Voyage AI by MongoDB builds embedding models, which represent content numerically, and rerankers, which take a query and a list of documents and return them ranked by relevance to the query. The embedding side includes four varieties: general-purpose (for example `voyage-4`), multimodal (`voyage-multimodal-3.5`), contextualized (`voyage-context-4`), and domain-specific (`voyage-law-2`). Claude Platform developers can use it as a third-party provider, given that Anthropic does not offer an embedding model.